Leila, a QA engineer, keeps four terminals open with a Claude Code session in each. She has been sticking paper notes on her monitor to remember which model each window is using.

The Claude Code status line can label each session for her. It is a bar at the bottom of Claude Code that runs a configured script, gives it JSON session data on stdin and displays the script's output. The field `model.display_name` holds the current model name. The cost-tracking and multi-line example scripts read it and print it in square brackets at the start of the row.

In Bash, with `jq` parsing the JSON:

```bash
#!/bin/bash
input=$(cat)
MODEL=$(echo "$input" | jq -r '.model.display_name')
echo "[$MODEL]"
```

The same value is `data['model']['display_name']` in Python and `data.model.display_name` in Node.js, where `data` is the parsed JSON.